**Identify the person, inside a request for access**

When someone adds a connector with **Continue with Claude** (beta), the developer is being asked something and asks something in turn. Claude wants access to the person's account, and it directs that to the developer's authorization server: this is Claude's request. Within it, the developer needs the person's identity and puts that question to Claude's side. This inner call, the sign-in request, goes to `auth.claude.com`.